The default pipeline of anthropics/riv2025-long-horizon-coding-agent-demo, an archived demo built for AWS re:Invent 2025, assumes Lambda + API Gateway + DynamoDB. The repository's `BUILD_PLAN_TEMPLATE.md` spells out what departing from that assumption involves. Other databases, such as RDS or Aurora, require VPC configuration in CDK. Compute other than Lambda, such as ECS or App Runner, requires new deploy workflows. The note appears in the template's `data_layer` element.